**Worked example: a budget spreadsheet with the `xlsx` skill**

The Claude Skills Cookbook (`skills/README.md` in anthropics/claude-cookbooks) demonstrates file generation with a small Excel task. Skills are packages of instructions, code and resources that give Claude specialized capabilities. When a skill makes a document, the file is created during code execution, the response carries a `file_id` for each created file, and the developer must fetch the content through the Files API before saving or processing it.

The request turns on the built-in Excel skill through `container` and adds the code execution tool. It uses `claude-sonnet-5-5` with `max_tokens=4096`.

```python
from anthropic import Anthropic

client = Anthropic(api_key="your-api-key")

response = client.messages.create(
    model="claude-sonnet-5-5",
    max_tokens=4096,
    container={
        "skills": [
            {"type": "anthropic", "skill_id": "xlsx", "version": "latest"}
        ]
    },
    tools=[{"type": "code_execution_20250825", "name": "code_execution"}],
    messages=[{
        "role": "user",
        "content": "Create an Excel file with a simple budget spreadsheet"
    }]
)
```

Next, the example walks through `response.content` until it finds a `tool_result` block whose output mentions a `file_id`. It hands that output to `extract_file_id`, a parsing function that the snippet calls without defining.

```python
file_id = None
for block in response.content:
    if block.type == "tool_result" and hasattr(block, 'output'):
        if 'file_id' in str(block.output):
            file_id = extract_file_id(block.output)
            break

if file_id:
    file_content = client.files.download(file_id=file_id)
    with open("outputs/budget.xlsx", "wb") as f:
        f.write(file_content.read())
```

The local file is opened in `"wb"` mode, and the download is binary content. The bytes come from `.read()`, which the cookbook says to use instead of `.content`. A similar caution applies when inspecting the file's metadata afterwards: the size field is `size_bytes`, not `size`.